**What gets resent when rotating an OAuth credential? (Managed Agents vaults, Ruby)**

Three values are new after an OAuth token refresh: the access token, its expiry and the refresh token. A rotation of a Claude Managed Agents vault credential sends those three, plus the repeated `type: "mcp_oauth"`. The server address, token endpoint, client ID, scope and client-secret settings given at creation (`mcp_server_url`, `token_endpoint`, `client_id`, `scope`, `token_endpoint_auth`) do not appear in this Ruby request, which goes to `client.beta.vaults.credentials.update`.

```ruby
new_auth = {
  type: "mcp_oauth",
  access_token: "xoxp-new-...",
  expires_at: "2026-05-15T00:00:00Z",
  refresh: {refresh_token: "xoxe-1-new-..."}
}

client.beta.vaults.credentials.update(credential.id, vault_id: vault.id, auth: new_auth)
```